Testing a greenhouse-control assistant, a developer sends two things while the agent is busy: a follow-up question and the result of a custom sensor tool. The question comes back with an empty timestamp, and the tool result comes back with one filled in. He wonders which is the bug.

Neither is. In Claude Managed Agents, `processed_at` records when an event finishes processing. On events sent to a session, it is `null` while the event is still queued behind earlier ones, which explains the `user.message`.

Three event types are exceptions: `user.define_outcome`, `user.custom_tool_result` and `user.tool_result`. They are processed on receipt and echoed back with `processed_at` already populated. His sensor reading was a `user.custom_tool_result`. Code that treats `null` as "still waiting in line" will never see these three types in that state.